`.design-sync/config.json` changes when you tell Claude which components to exclude from Claude Code's `/design-sync` command, and that change should be committed. Exclusions let a design system fit the size limits: at most 4,080 published files and 256 MiB in total. Count up to two files per component, plus the moved files on your first sync after a move from standalone Claude Design. Before Claude Code v2.1.334, a sync can stop at about 1,000 files, so update.